**Read-only mode in the Claude Desktop configuration window**

Read-only mode is the state in which Claude Desktop's in-app configuration window for third-party inference displays the deployed values without allowing edits. The window opens this way when a managed profile on the device sets any key other than app-behavior keys. To author a new configuration, use a device that does not have such a profile.